Two values should come back from Claude for each plant in a garden-center app, yet the Java developer sees only one of them requested. The class keeps its fields `private`, with one accessor named `getCommonName()` and a terser one named `sunlight()`.

With structured outputs, the Claude Java SDK builds the JSON schema for Claude's reply from the class. For a `private` field with a `public` getter, the property name comes from the getter: `getMyValue()` over a field `myValue` produces `"myValue"`, so `getCommonName()` produces `"commonName"`. A getter whose name breaks that convention has to carry Jackson's `@JsonProperty` annotation.

```java
static class Plant {
    private String commonName;
    private String sunlight;

    public String getCommonName() { return commonName; }

    @JsonProperty
    public String sunlight() { return sunlight; }
}
```

Declare the class top-level or `static` nested, because Jackson can't instantiate non-static inner classes.